**Help with the operational work of small nonprofit teams**

Fundraising, marketing, and hiring all generate operational work that stretches small nonprofit teams. Anthropic offers a set of new skills to take on that work, and it extends them to every nonprofit organization that has been verified. The skills are delivered through a plugin called Claude for Nonprofits.